How can a reader tell that a summary left nothing out? When the output has no fixed structure and its form is not standard from one run to the next, omissions are hard to spot. Such summaries also take more effort to read and fit poorly into real-world use. The Claude Cookbook guide "Summarization with Claude" attributes these three drawbacks to its basic summarization approach, a plain bullet-point request sent to `claude-sonnet-5-5` without any defined output format beyond `<summary></summary>` tags.